**Q: Why won't `extends Anthropic.MessageParam` or `implements Anthropic.MessageParam` compile anymore? TypeScript, `@anthropic-ai/sdk` 1.0.0.**

Version 1 of the Claude API TypeScript SDK, the first to use API version `2026-10-21`, turned `MessageParam` from a single interface into `UserMessageParam | AssistantMessageParam | SystemMessageParam`. An interface can't extend a union, and a class can't implement one, so both declarations fail.

If your type must cover every role, switch to a type alias with an intersection:

```typescript
// Before
interface StoredMessage extends Anthropic.MessageParam {
  id: string;
}

// After
type StoredMessage = Anthropic.MessageParam & { id: string };
```

If it only ever represents one role, keep your interface or class and name that role's type, such as `UserMessageParam`, in place of the union. Only the types changed, so the requests that the SDK sends have the same fields and values as before.